**The `jwks_uri` key set for signing in with Claude**

`jwks_uri` is the discovery document field that points to the signing keys for ID tokens in signing in with Claude, a beta service on Claude Platform. Its value is `https://identity.anthropic.com/users/jwks.json`. The key set holds P-256 elliptic curve keys for ES256 and RSA keys for RS256, and every key has a `kid` and an `alg`. An ID token's header carries the `kid` and `alg` of the key that signed it, and the app uses those two values to select the key.